Even a repeat part with no CAD model pauses for the estimator before pricing. Such a line, like one with a current routing or one handled without Autodesk Fusion, is presented with the operation list behind its price and its tolerance reading; a part identified by number alone gets the revision its routing covers and a note that no drawing was read. Modelled lines add the model, every `inferred` datum by name among the datum assumptions, and the model's open questions. This universal stop is Gate 3, step 8 of `rfq-to-quote` in Anthropic's Claude for Manufacturing plugin.